# Troubleshooting: reading the reply from `/schedule` in Claude Code

The `/schedule` command in the Claude Code CLI creates and manages cloud scheduled tasks, a research preview feature that runs a saved prompt in the cloud. If one of its requirements isn't met, you get `Unknown command: /schedule` or a message that explains why the command is unavailable.

The central requirement is a claude.ai subscription login. A Console API key doesn't satisfy it. Neither does an Anthropic profile or federation credential, nor a cloud provider such as Amazon Bedrock, Google Cloud's Agent Platform, or Microsoft Foundry.

**`/schedule is available with Claude for Enterprise — ask your admin about migrating from API-key access`**

This appears when you are authenticated with a Console API key or an Anthropic profile and feature-flag fetching is enabled. On versions before v2.1.268, a fully signed-out session showed this same text, so on an older CLI it can also mean that you have no credential at all.

**`/schedule requires a claude.ai subscription. Run /login to sign in with your claude.ai account.`**

You are completely signed out, with no API key or any other credential, and feature-flag fetching is enabled. Run `/login` as the message says.

**`Cloud sessions are disabled by your organization's policy`**

`/schedule` depends on cloud sessions, and your organization's policy has disabled them. Before v2.1.268, this situation returned `Unknown command: /schedule` with no explanation.

**`Unknown command: /schedule`**

This reply names no cause. Start by checking how you are authenticated, and on a version older than v2.1.268, ask whether organization policy disables cloud sessions.